Streaming thinking summaries is a pattern for Claude API applications that use thinking, the feature in which Claude reasons through a problem before answering. The application shows a summary of that reasoning as it arrives and then shows the answer. What the user reads first is a summary of Claude's thinking. The interface should allow for a response with no thinking to show, because under adaptive thinking, on any model that has it, Claude thinks only when the request calls for it.